**`tool_reference`: one shape for both blocks**

`tool_reference` is the object that names a tool in mid-conversation tool changes, the Claude API beta (header `inline-tools-2026-09-15` or `mid-conversation-tool-changes-2026-07-01`; Claude Sonnet 5 excluded) for adding and removing tools between turns. It goes in the block's `tool` field and looks the same in either block type, as these Python dicts show:

```python
{"type": "tool_removal", "tool": {"type": "tool_reference", "name": "get_weather"}}
{"type": "tool_addition", "tool": {"type": "tool_reference", "name": "get_forecast"}}
```

A tool added by reference must already be declared in `tools[]`. The system message holding a `tool_removal` must come right before an assistant message or end `messages`.